**Design note: conditions for discarding history after threshold compaction**

Our agent uses threshold compaction on the Claude Messages API (beta header `compact-2026-01-12`, edit type `compact_20260112`, with `pause_after_compaction` enabled). At each compaction it may shrink its message list to the `compaction` block, which holds the API's summary, plus the last three messages. These rules govern that step.

**Finding the event.** We scan `response.content` for `block.type == "compaction"`. The stop reason is not a reliable signal, since a blocked summary yields `"refusal"` where a normal one yields `"compaction"`.

**Requiring a summary.** A block whose `content` is `None` summarizes nothing. In that case the history stays intact and the request continues with all of it.

**Protecting async tool calls.** The agent uses async tools, where a call counts as running while its latest `tool_result` before the block has `status: "running"`. Two situations block the shrink: a call was still running at the block, or one of the three retained messages holds a `tool_result` for an earlier call. Those calls need the original messages, so we keep the list, append the response and continue.

**Handling thinking.** Retained thinking blocks were generated against the full history. On models with preserved thinking they fail the prefix check after a summary replaces it, which can cause a 400 error. One option is server-side removal: send the `thinking-binding-controls-2026-08-01` beta header and set `prefix_mismatch_behavior` to `"drop_block"` in the thinking block binding settings (`PrefixMismatchBehavior` in Go and C#, `prefixMismatchBehavior` in PHP and Java). On Claude Sonnet 5.5 and Claude Haiku 5.5 it requires `thinking: {"type": "adaptive"}`, so requests to those models with another thinking setting remove the blocks client-side.